Before circulating a CSV of acquired contracts, Mateo, a legal operations specialist, spots stray apostrophes at the start of some cells and none in the header row. He asks whether the file is corrupted.

The apostrophes are the formula injection defense required by the integration-management skill in Anthropic's corporate-legal plugin. Prefixing a cell with a single quote keeps a spreadsheet from running its text as a formula:

`'=SUM(A1:A10)` → `=SUM(A1:A10)` (displayed as text, not executed)

The rule applies to every cell containing text from a document, a tool result or a user paste. Column headers that the writer controls and values that it computes are safe, which explains the clean header row. For CSV, the skill adds a second step: embedded commas, double quotes and newlines are also escaped, using RFC 4180 quoting.